**How do I tell where a Claude Tag workspace setting came from in Terraform?**

Read the `sources` attribute. Every item returned by the `anthropic_beta_claude_tag_slack_workspaces` data source in the Anthropic Terraform provider has a read-only `sources` attribute next to `settings`. For each setting, `sources` names the settings level that the value in `settings` comes from. It has six members: `enabled`, `environment_id`, `guest_policy`, `instructions`, `model` and `reply_mode`.

When the optional argument `include_inherited` is `true`, `settings` holds what applies in each workspace once the organization's Slack defaults are taken into account, and every member of `sources` names the level a value comes from. When it is `false` or left out, `settings` holds what each workspace itself stores.